An analyst at a logistics firm has Claude clicking through an inventory program to pull stock levels. The runs work, but she notices that the later steps of a long run are more expensive than the first ones. A coworker then mentions that the program also ships with a command line.

Her automation relies on computer use, the Messages API feature in which Claude operates a desktop by viewing screenshots. Every screenshot stays in the conversation, so each step costs more than the one before. For that reason a direct interface is the better choice whenever one exists: an MCP server (a service that offers its functions to Claude as tools), an API or a command line. She should switch this job to the command line and keep computer use for software that has none of the three.